**Does the `ant` CLI cover memory stores, or is that SDK-only for now?**

The CLI covers them. Claude Managed Agents memory stores, the workspace-scoped collections of small text documents that persist across an agent's sessions, can be managed from the command line with the `ant beta:memory-stores ...` commands. Memory stores are in public beta under the `agent-memory-2026-07-22` beta header.

That makes the shell a third way in, next to the SDKs and raw HTTP. The SDK namespace is `client.beta.memory_stores` in Python, `client.beta.memoryStores` in TypeScript and `client.Beta.MemoryStores` in Go, and the HTTP endpoints live under `/v1/memory_stores`. Whichever route changes a memory, every mutation creates an immutable memory version with a `memver_...` ID.